When a whole Claude organization needs more throughput, the fix is a separate request for higher limits and not an API call. Provisioning code can set and clear overrides for individual workspaces (except on Claude Platform on AWS), and it can read the organization's current values, for instance with `client.organization.rate_limits.list()` in the Python SDK. Updating the organization's own limits is outside what the Rate Limits API supports.